A support engineer named Kwame has a ticket saying that the company's Zoom event notifications no longer arrive. He wants a short list of likely causes in order and a way to check each fix, and he wonders which workflow in the Zoom plugin for Claude suits the job.

The `debug-zoom` skill, part of the partner-built Zoom plugin in the anthropics/knowledge-work-plugins repository, fits his ticket. Its description reads: "Use when auth, API, webhook, SDK, or MCP behavior is failing and you need a ranked hypothesis list plus verification steps."

That sentence sets two conditions. Something in one of five areas (auth, API, webhook, SDK or MCP) must be failing, and the user must want possible causes in ranked order together with steps to verify. Kwame's missing notifications point to webhook behavior, and the ranked list is exactly what he asked for.